"Where does my class go in the request?" asks a developer whose Ruby service turns podcast transcripts into episode summaries. She has defined the shape she wants as a Ruby class and is about to write a method that converts it into a schema hash.

That conversion isn't needed. With structured outputs, the stable feature that makes Claude's reply follow a schema, the Claude Ruby SDK accepts the class itself. It must be a subclass of `Anthropic::BaseModel`, and it is passed to `client.messages.create` as the `format` value inside `output_config`.

```ruby
class Episode < Anthropic::BaseModel
  required :title, String
  required :topics, Anthropic::ArrayOf[String]
end

message = client.messages.create(
  model: Anthropic::Model::CLAUDE_OPUS_5_6,
  max_tokens: 1024,
  messages: [{ role: "user", content: transcript }],
  output_config: { format: Episode }
)
```

Here `transcript` is the app's own text. `Episode` appears as a bare class name, with no instance created. Claude Opus 5.6, used in this request, is among the models that support structured outputs.